Nobody can tell a second-year graduate student how much his proposed project will matter, and he finds he cannot put a number on it either. He can, however, name a published study and an idea of his own that sit close to it.

Phase 5, Comparative Assessment, of the Optimization Function Selection reference in the scientific-problem-selection skill of Anthropic's bio-research plugin is built for this. It holds that comparative assessment is valuable even when absolute impact is hard to estimate. The exercise compares three related projects: his own and two alternatives, taken from the literature or hypothetical. Each gets a table row listing its framework type, an X-axis score and a Y-axis score (each Low, Medium or High, with reasoning), and an overall assessment. The axes are the two measures of the project's framework; for basic science, they are how much was learned and how general the object of study is.